NDAs (non-disclosure agreements), quotes, approvals, follow-ups, renewals and contract registers are the six kinds of document work for which one Claude marketplace plugin says it supplies ready-made skills. Those skills are packaged alongside an MCP (Model Context Protocol) server that the listing identifies as the official one from PandaDoc. Server and skills together make up the PandaDoc plugin.